**Does Claude Max stop working the moment I cancel?**

*I've been putting off cancelling Claude Max because I assume I'll lose access immediately and waste the rest of what I paid for. Is that how it works?*

No, access doesn't end when you cancel. For a Claude Pro, Max, or Ultra subscription, the cancellation takes effect at the end of your current billing period, and you can keep using the paid plan until then. If you cancel Max partway through a period, you still have Max for the remaining days of that period. Waiting too long carries a risk, since you need to cancel at least 24 hours before your next billing date to avoid paying for another period.